**Building a small shell dashboard for Claude Managed Agents. Which URLs give me the session list, and then one session in detail?**

Two GET requests cover it. `GET https://api.anthropic.com/v1/sessions` lists sessions, and adding a session ID to that path, as in `/v1/sessions/$SESSION_ID`, retrieves that session's details. Both calls carry the same four common Managed Agents headers: the JSON content type, your API key, the `anthropic-version` date and the `anthropic-beta` value. A Bash array keeps you from typing them twice.

```bash
HEADERS=(
  -H "Content-Type: application/json"
  -H "x-api-key: $ANTHROPIC_API_KEY"
  -H "anthropic-version: 2026-10-21"
  -H "anthropic-beta: managed-agents-2026-04-01"
)

# List sessions
curl https://api.anthropic.com/v1/sessions "${HEADERS[@]}"

# Get one session's details
curl https://api.anthropic.com/v1/sessions/$SESSION_ID "${HEADERS[@]}"
```